Halfway through a garden-planning app's account-linking feature, a developer starts writing regular expressions to match the error text that comes back from Anthropic. Most of that work is unnecessary. Claude Platform OAuth, currently in beta, follows OAuth 2.0 (RFC 6749) in three places: the authorization code flow, the token endpoint at `https://auth.claude.com/v1/oauth/token`, and error responses.

On a redirect, a failure arrives as `error`, `error_description`, `state`, and `iss` query parameters. The codes are the standard ones, such as `access_denied` and `server_error`, apart from `user_profile_already_linked`. The token endpoint returns JSON with `error` and `error_description`, so the app can branch on `error`.

Rate limiting, an outage, an unknown `grant_type`, or an overlong parameter can produce another format that might not be JSON. When a response has no string `error`, the app handles it by HTTP status. Endpoints and behavior can change during the beta.